Claude, as Anthropic presents it on its healthcare solutions page, understands the complexity of three areas: medical coding, payer rules and clinical decisions. Under the heading "Powerful and contextual," Anthropic says that Claude reviews an organization's records and policies and then shows where its answers came from. The company sums up the claimed time savings in one line: "Work that took days now takes minutes."